**Looping over web pages or desktop actions from a script is not available**

A loop in Claude's code cannot operate `browser_toolset_20260801` (browser use) or `computer_toolset_20260801` (computer use). The only `allowed_callers` value that these two toolsets take is `"direct"`, so a code execution tool version cannot be listed as their caller. Tools that arrive through an MCP connector are likewise unavailable to such a script. All three are exceptions to programmatic tool calling, the Claude API feature that requires code execution version `code_execution_20260120` or later.